Having onboarded three clients on Google Cloud, a developer at a trade-show lead-capture company reuses the same notes for the first client on Azure. The notes say to lowercase the client's ID and send back one identifier.

Neither instruction carries over. For a customer-held Azure Key Vault key under Enterprise Frontier Safeguards (EFS) on Claude Platform, the customer follows Anthropic's Azure Key Vault guide and, where it adds the organization tag, also adds the tag `anthropic-efs-user-profile`. The value is the customer's user profile ID with its capitals kept, so `uprof_011CZkZCu8hGbp5mYRQgUmz9` goes in unchanged.

Three values come back from the client: the vault URI, the key name and the tenant ID. Before registering the key, the developer confirms from company records or a trusted contact that the tenant is the client's, because Anthropic doesn't verify who owns a key.